Cease-and-desists, DMCA takedowns and watch-service follow-up fall to brand protection managers; registration tracking, renewal deadlines and open source compliance checks to legal ops. Matter intake, clearance first passes, and portfolio and renewal tracking suit IP paralegals or specialists. Enforcement decisions, clause review, portfolio oversight and freedom-to-operate (FTO) triage are in-house IP counsel's workflows. Per-client matter workspaces, clearance, FTO triage and clause review serve law firm IP associates, while clearance, clause review and portfolio maintenance, excluding patent claim drafting, serve trademark/copyright prosecutors. That mapping defines the audience of Anthropic's IP Counsel Plugin, `ip-legal`, in claude-for-legal.